**Employee IDs where an email should be**

At the manufacturing company where Olga administers identity, OneLogin usernames are staff numbers such as E40718. She has rolled Claude out on an Enterprise plan, and engineers who sign in with their work accounts can't reach their seats.

Her setup matches a common cause of the OneLogin email mismatch with Claude. The **Parameters** tab, which configures SCIM provisioning (seat creation), maps the email attribute to **Username**, and Username may be an employee ID or a short name. Meanwhile the SAML attribute statement, used for single sign-on, sends the **Email** field. Claude matches logins to seats by email and requires an exact string match, so a seat provisioned with E40718 never matches the address sent at login. Olga should switch the SCIM mapping to the Email field, then run a full re-sync. Console organizations using SCIM provisioning can hit the same problem.